Text and images going in, text coming out, 1M tokens of context, and up to 128K tokens of output: these specifications describe Anthropic's Claude Fable 5.2. The 128K figure is the ceiling for a response on the synchronous Messages API, while the 1M figure is the size of the context window. An application that needs both a million-token window and image input can use Claude Fable 5.2, whose Claude API model ID is `claude-fable-5-2`.